**My validator flags two `assistant` messages in a row after compaction. Should I merge them or drop one?**

Leave both. With on-demand compaction on the Claude API (beta, header `compact-2026-09-04`), a turn that happens while the API is writing the summary isn't covered by it. A typical case is the reply to the last summarized `user` message. That turn stays unchanged, directly after the `compaction` block:

```json
[
  {"role": "assistant", "content": [{"type": "compaction", "content": "...", "signature": "..."}]},
  {"role": "assistant", "content": "For Recipe, use title, description, servings, prep_minutes, and cook_minutes."},
  {"role": "user", "content": "Now do the same for Ingredient."}
]
```

Back-to-back assistant messages are fine here because the block still comes first, so relax your validator. Compaction in the background builds on this same behavior.